Eight tools make up the set that Claude gets for working with a Cloudflare account. Two have names that begin with `d1_`, namely `d1_studio` and `d1_raw`, and one is called `workers_diagram`. The remaining five are `docs`, `search`, `execute`, `whoami` and `submit_feedback`. All eight belong to the Cloudflare connector, which appears in the Claude marketplace on claude.com.